The volunteer who handles posts for an animal shelter notices that hers start slowly, end without asking anything of the reader, and trail a dozen hashtags. The `content-creation` skill in Anthropic's marketing plugin, published in the anthropics/knowledge-work-plugins repository, lays out a social media post in four parts. The hook is the first line, and it grabs attention with a question, a bold statement or a number. The body is either 2-4 concise points or a short narrative, such as one dog's story. The CTA, or call to action, tells readers what to do next: comment, click, share or tag. The hashtags number 3-5 and are relevant to the post, with the skill noting that this is platform-dependent. Her dozen would need trimming under that range.